A solo consultant wants to put a finance chat demo online for a client meeting with just one service to look after. The CopilotKit finance assistant quickstart in Anthropic's claude-quickstarts repository has two pieces: a static frontend in `web/dist` and a Node server that streams SSE (server-sent events). They can be deployed together or apart.

The consultant's choice is the single-process deployment, which suits Railway, Render, Fly.io, a VPS or any Docker host:

```sh
npm install && npm run build && npm start
```

One port then serves both the API and the built frontend. He sets `ANTHROPIC_API_KEY` and the three agent ID variables: `ANTHROPIC_ENVIRONMENT_ID`, `ANTHROPIC_AGENT_ID` and `ANTHROPIC_AGENT_VERSION`. The deployed endpoint has no auth, and every message spends his API credits.